# Following one secret through Claude Tag, stop by stop

This trace tracks a billing API key from an environment variable to a live request. It uses the Python SDK and the Claude Tag API, a beta (header `experimental-claude-tag-2026-10-21`) for Claude Enterprise organizations only.

**Stop 1: the create call.** The key enters a Claude Tag Bundle, which holds credentials for outside services, as a `bearer` credential. The header's `value` is the complete value, so the `Bearer` scheme is written out.

```python
import os
import anthropic

client = anthropic.Anthropic()
secret = os.environ["BILLING_API_KEY"]

credential = client.beta.organization.claude_tag.bundles.credentials.create(
    "capp_011CZkZjLP1cWxj5EtMmdgbq",
    display_name="Billing API",
    allowed_hosts=["billing.example.com"],
    auth={
        "type": "bearer",
        "headers": [{"name": "Authorization", "value": f"Bearer {secret}"}],
    },
)
print(credential.id)
```

**Stop 2: the response.** A `bundle_credential` object comes back without the key. Its `auth` lists the type and the header name `Authorization`, with no value. Keep the `id`, which starts with `apc_`, because later requests need it. No response from the Claude Tag API ever holds the secret.

**Stop 3: the outbound request.** In a support channel where the Bundle is attached, Claude runs a command such as `curl` against `billing.example.com` over HTTPS. Claude Tag lets the request through and adds either the secret or an access token obtained with it. Claude itself isn't given the secret.

**Stop 4: the service's reply.** Claude reads this response. A service that echoes the secret back exposes it to Claude at this point.